**Claude Models on Google Cloud (Anthropic managed) and Legacy ZDR**

Claude Models on Google Cloud (Anthropic managed) has extra guidance for organizations with a Legacy Zero Data Retention (ZDR) arrangement that adopt customer-owned storage in Enterprise Frontier Safeguards (EFS, beta). Such an organization should consult its Anthropic account team before selecting or attaching its Google Cloud Storage bucket, because Sealed Safety Data might go to Anthropic-managed storage at first. In the Claude Console, it should use a new workspace, choosing the **Enterprise Frontier Safeguards** card and the bucket while creating that workspace.